A backend engineer at a publishing house, Tomás, is designing a database table that remembers which skill each editorial workflow uses. He has seen one identifier, `skill_01JAbcdefghijklmnopqrstuvw`, and plans a fixed-width column plus a regular expression that rejects anything shaped differently.

That validation could break later. In the Claude API's Get Skill Version endpoint, `GET /v1/skills/{skill_id}/versions/{version}`, the `skill_id` path parameter is a string that uniquely identifies the skill, and the format and length of these IDs may change over time. Tomás should store the value as a variable-length string, skip the pattern check, and place the ID unchanged in the path when he fetches a version:

```bash
curl https://api.anthropic.com/v1/skills/$SKILL_ID/versions/$VERSION \
    -H 'anthropic-version: 2026-10-21' \
    -H "Authorization: Bearer $ANTHROPIC_API_KEY"
```